**HTTP status in the Zoom GraphQL API**

The Zoom GraphQL API (beta) always returns HTTP 200, according to the GraphQL reference in the rest-api skill of the partner-built Zoom plugin for Claude. A failed query is reported in the response body, in an array named `errors`, and not through the HTTP status code. The reference's wording is: "GraphQL always returns HTTP 200. Errors are in the response body". Its sample failure, a "User not found" message, arrives as an entry in that array.